**One handler for finished, cut-off and failed replies**

Ravi wants every tenant message to end up either with a repair worker or with the building's manager. His app uses structured outputs, the Claude API feature that takes a JSON schema in `output_config`. The response's `stop_reason` tells why Claude stopped, so his Python handler branches on it:

```python
import json
import anthropic

client = anthropic.Anthropic()

TICKET_SCHEMA = {
    "type": "object",
    "properties": {"unit": {"type": "string"}, "summary": {"type": "string"}},
    "required": ["unit", "summary"],
    "additionalProperties": False,
}


def ask_claude(message, max_tokens):
    return client.messages.create(
        model="claude-opus-5",
        max_tokens=max_tokens,
        messages=[{
            "role": "user",
            "content": f"Write a repair ticket for this message: {message}",
        }],
        output_config={
            "format": {"type": "json_schema", "schema": TICKET_SCHEMA}
        },
    )


def handle_message(message):
    response = ask_claude(message, max_tokens=4000)
    if response.stop_reason == "max_tokens":
        response = ask_claude(message, max_tokens=16000)

    if response.stop_reason == "end_turn":
        text = next(b.text for b in response.content if b.type == "text")
        send_worker(json.loads(text))
    else:
        send_to_manager(message)
```

A cut-off Claude Opus 5 reply gets one retry with a higher limit, a finished one is parsed, and anything else reaches a person. `send_worker` and `send_to_manager` are Ravi's own functions. This code doesn't handle API errors, such as a rate limit error, so he must handle those too, or a message could get lost.